"Building signals that trade themselves" is a session from Code with Claude London about the use of AI at the investment firm Man Group. According to the session's description, Man Group had trading signals in production at that time, running real capital, that AI had researched, backtested and proposed. The speaker was Tushara Fernando, who explained what made this possible inside a regulated investment firm.